Project tags don't act retroactively in the Usage and Cost Analytics API's beta reports for Claude Enterprise organizations. A project tag is a key-value label on a claude.ai project, and usage is counted toward the value that the project had when the usage occurred. Setting the tag, changing it or removing it leaves earlier usage where it was. These reports also read only the project's own tags: usage outside a project has no tag value, even when its chat or session carries a tag.